**Finding reviewed MCP servers for Claude Code**

Someone who wants a remote Model Context Protocol (MCP) server for Claude Code, and prefers to pick from connectors that have been reviewed, can browse claude.ai/directory. That catalog is the Anthropic Directory. Its remote servers are usable from Claude Code through `claude mcp add`, because Directory connectors and Claude Code share one MCP infrastructure. Each server should still be one you have verified as trustworthy.